The widths 768px, 1024px and perhaps 1440px correspond to tablets, desktops and large screens in a typical hand-written responsive stylesheet, according to Anthropic's October 10, 2025 article "Build responsive web layouts". A developer writes base styles first and then changes layout, typography and spacing at each of those widths. The mechanism that applies the overrides is the CSS media query. The desktop rule in the article's example looks like this:

```css
@media (min-width: 1024px) {
  .container {
    max-width: 1200px;
    margin: 0 auto;
  }
}
```